**Archiving a Claude Managed Agents dream gives me a 400. Why? Also, should I expect an `archived` status afterward?**

A 400 is what archive returns when the dream is still `pending` or `running`. Dreams, the research-preview jobs that reorganize an agent's memory store, can be archived only in a terminal state: `completed`, `failed` or `canceled`. Cancel the active dream first, then archive it. In the Python SDK:

```python
client.beta.dreams.cancel(dream.id)
client.beta.dreams.archive(dream.id)
```

As for status, archiving leaves it alone. The call sets the `archived_at` field, so a `canceled` dream still reads `canceled`, and `archived_at` is what tells you it was archived. Calling archive again on an already-archived dream is an idempotent no-op.